Suppose the branch is present on the git host, yet a session in a Claude Code self-hosted environment (public beta, Team and Enterprise plans) still fails with `couldn't find remote ref`. If the runner has a `checkout` hook, which replaces the runner's clone, the text may come from one of the hook's own git commands writing to stderr ahead of a non-zero exit. Locate the command, then fix either the ref it requests or the remote it fetches from. The revision the session actually requested reaches the hook as `CLAUDE_RUNNER_REPO_REF`.